**Inviting meeting participants into a Zoom App**

Asking other people in a meeting to open a Zoom App can be done with `sendAppInvitation`, which in this example receives an object holding `action: 'open'` and the text of a message:

```javascript
async function inviteParticipants() {
  await zoomSdk.sendAppInvitation({
    action: 'open',
    message: 'Join the poll!'
  });
}
```

The same app lists `sendAppInvitation` in the `capabilities` array given to `zoomSdk.config()`, together with `getMeetingParticipants`, `getMeetingContext` and `shareApp`. The code comes from the sample poll app in the In-Meeting Apps guide, which the Zoom plugin in Anthropic's `knowledge-work-plugins` repository provides.